A part-time controller serves a handful of small businesses that pay for different accounting plans. His worry about asking an assistant for figures is that, when a company's books can't supply an answer, he might be handed a plausible number anyway.

The Claude marketplace listing for NumbersGame MCP, which connects QuickBooks Online and Xero to Claude, addresses this case. It states: "Claude tells you plainly when a company's ledger or subscription tier can't answer a request, rather than guessing." The statement is the listing's own claim about use with NumbersGame MCP. It names two reasons that a request may go unanswered: the company's ledger and the company's subscription tier. Going by that description, when the controller asks for something that one client's ledger or tier can't provide, he should expect a direct statement saying so in place of a guess.